A developer at a media company likes to have a Claude Code session start a second session for a side task. Working in the company's self-hosted environment, she asks it to start one in an Anthropic-hosted environment, and the tool call is refused.

Her session runs behind the self-hosted Agent Proxy, the public beta proxy that sits in the company's network between sessions and the services they call. With this proxy, Anthropic refuses some built-in session tool calls that send work outside the session's environment. Starting a session in an Anthropic-hosted environment is one example of such a call.

The refusal is one of the proxy's stated limits. A team whose workflows hand work from a session to another environment should check those workflows against this limit before moving sessions behind the proxy.